**Q: If I remove a channel from Claude Tag today and set it up again next week, do I get the same ID back?**

No. In the Claude Tag API (beta, Claude Enterprise organizations only), removing a channel and setting it up again gives it a different `slch_` ID, and requests with the old ID return `404`. A workspace's `slws_` ID follows the same rule when the workspace is removed and set up again.

Just one other event changes such an ID: replacement. It can happen when someone sets a channel up again in claude.ai while read-only mode is off, which can replace the channel's record. To get the current ID afterward, filter List Slack Channels by `slack_workspace_id` and `slack_channel_id`, Slack's own IDs.